**Worked example: from a question to an approved change with GoMarble**

Suppose a marketer advertises on Meta and Google and sells through Shopify. This example follows that marketer through GoMarble, a plugin in the Claude marketplace whose listing presents it as GoMarble's paid media (paid advertising) agent inside Claude. Each step uses a capability that the listing claims.

1. **Connect the accounts.** The marketer links Meta and Google with Shopify. GoMarble also covers TikTok, LinkedIn and Microsoft Ads among ad platforms, and GA4, Klaviyo and Search Console among the services that it connects them with.

2. **Ask a question.** With the accounts linked, the marketer asks what changed and why, which is the use that the listing gives for these connections.

3. **Request an action.** The marketer might ask GoMarble to cut wasted spend or to shift budget. Launching a new campaign or editing an existing one is another option, since the listing names that ability for Meta and Google campaigns.

4. **Review the proposal.** Nothing is altered yet at this point. According to the listing, a change is proposed first and is applied only after the user approves it.

5. **Approve the change.** Once the marketer gives approval, the proposed change is applied.

6. **Arrange monitoring.** Finally, the marketer sets up an agent that watches the accounts on a schedule, a feature that the GoMarble plugin offers its users.